**Server-to-Server OAuth and User OAuth in the Zoom REST API: A Comparison**

The Token + Scope Playbook, a troubleshooting file in the partner-built Zoom plugin in Anthropic's knowledge-work-plugins repository, separates two kinds of Zoom OAuth app. They differ in purpose, in consent, in how a request names a user and in how expiry is handled.

| | Server-to-Server (S2S) OAuth | User OAuth (authorization_code / PKCE) |
|---|---|---|
| Purpose | Backend automation | Per-user actions |
| Consent | No user consent screen | User consent |
| The `me` keyword | Not used; supply a real userId or email where required | Used, as in `users/me/...` |
| Expiry | Refresh on the server and cache with a buffer | Refresh tokens and retry on `code=201` |

The row on the `me` keyword has visible consequences. When a call to `users/{id}` returns `1001 user does not exist` or "invalid access token", the playbook says that a breach of this rule is often the reason. An S2S app should name a real user by userId or email where one is required, and a User OAuth app should use `me`.

Expiry is handled differently as well. S2S access tokens expire quickly, so the playbook advises refreshing them on the server and caching them with a buffer. For a User OAuth app, the signal is `code=201` with the message "Access token is expired." The playbook's advice in that case is to refresh tokens and retry the request.